**Comparing the two descriptions of Delulus Director**

The Claude marketplace page for the Delulus Director plugin (claude.com/marketplace/plugins/delulus-director) describes its scope in two places, and the two lists of topics overlap without being identical.

The first is the summary of the whole plugin, which offers guidance to students taking the Delulus Productions filmmaking course. The second is the description of course-routing, one of the plugin's two included parts. The other part is the Delulus Director connector, whose destination is director.delulus.productions, and course-routing is meant for course work done with that connector.

| Topic | Wording in the plugin summary | Wording in the course-routing description |
|---|---|---|
| Ideas | not named | developing ideas |
| Story | story | story and the Beat Map |
| Script | Script Draft | the Script Draft |
| Characters | characters | characters and Midjourney prompts |
| Direction | directing | not among the items compared here |
| On-screen work | performance | acting |
| Post-production | editing | editing |

Story, the Script Draft, characters and editing show up in both descriptions. The plugin summary also lists video prompts, and it says "performance" where the course-routing text says "acting." Developing ideas, the Beat Map and Midjourney prompts are named in the course-routing description, which pairs the Beat Map with story and pairs Midjourney prompts with characters.

A Delulus Productions student working on a Beat Map, for example, is doing a task that course-routing names, and the Delulus Director plugin includes that component together with the connector to director.delulus.productions.